**When `access_via` is missing from `claude_code_security_scan_project_member_updated`**

The `access_via` field tells how an actor was authorized to change a person's access to a Claude Code Security scan project. On the `claude_code_security_scan_project_member_updated` activity from the Compliance API (`GET /v1/compliance/activities`), the field is optional and is missing in two situations. It is absent when no project relationship was involved, as with an automated change. It is also omitted from events that were recorded before the field was introduced.